The hardware requirement for App Attest is a physical device with a Secure Enclave. App Attest is how iOS and macOS apps authenticate direct-from-device calls to the Claude API without shipping a key, and it cannot be performed in the Simulator or on hardware that has no Secure Enclave. While a developer works in the Simulator, the app should authenticate with an API key instead. The Claude for Foundation Models Swift package, through which apps use App Attest, is in beta and requires the OS 27 betas.